**Which requests carry the extra line**

A developer at a retail chain is writing the code that keeps Claude access in step with the staff directory. Some calls deal with individual people and invitations, and others deal with teams and roles. He needs to know which ones require a special opt-in.

In the Claude Enterprise Admin API beta, announced on July 14, 2026, the answer depends on what the request touches. Requests for groups and custom roles need a beta header:

```
anthropic-beta: ce-user-management-2026-07-13
```

Requests for members and invites need no beta header. His code therefore adds the header when it manages a group, changes who belongs to one or reads a custom role. It can leave the header off when it lists, finds or removes members, changes a member's role, or sends and withdraws invites. The date inside the header value is 2026-07-13, one day before the announcement.